**Session threads of a workflow run: archiving belongs to the server**

The session threads of a workflow run in Claude Managed Agents (beta) are archived by the server itself. A workflow run is the server's execution of a program that the primary thread's agent writes, and it creates session threads of its own. Your client does not need to archive these threads, and it is unable to do so while the run is open.